Organization webhooks (beta) on Claude Platform are only partly covered by customer-managed encryption keys (CMEK). Three fields of an endpoint, namely its name, description, and signing secret, are encrypted with the customer's key, provided the organization's Default Workspace uses a key. All remaining fields are encrypted with Anthropic's key. Endpoint URLs and event types belong to that second group.